**Questions and answers on Telegram Posts Skills - Automations.app**

*What is it?*
It is a plugin listed on the Claude marketplace, made up of 12 Telegram Posts Agent Skills. Its listing gives their scope as channel and group briefs, announcements, message formatting, media posts, link digests, discussion prompts, polls, pinned guides, offers, moderation notices, corrections, and approval-ready handoffs.

*Which skill helps when a post was wrong or plans have changed?*
The skill for that is `telegram-correction-status-update`. It prepares posts for a Telegram channel or group that correct an error, report a delay or a cancellation, give an incident update, or clarify something. The posts are prepared with accurate chronology, uncertainty, clear action and evidence.

*How does the plugin handle pictures and files?*
The `telegram-media-post-brief` skill covers them. What it prepares is a brief, a plan for the post, and it does so for images, documents, media albums and attachments. Captions are to be clear, the assets are put in order, and the brief also addresses accessible context, rights, and safe handling of attachments.

*Can it help to start a conversation in a group?*
Yes, through `telegram-group-discussion-prompt`. This skill drafts discussion starters for groups, questions for a community, openings for a member Q&A, and linked channel discussion prompts. The aim stated for these drafts is to invite relevant voluntary participation.